A construction company has launched an internal scheduling application, and the systems administrator has been told that only project managers should be able to reach it. He needs a new rule that controls access to the application.

The company handles this through ZPA, the private access product in the Zscaler cloud security platform. The Zscaler plugin for Claude, which is built in part for creating and managing policies, includes a slash command for the task:

```
/create-access-rule
```

According to the plugin's Claude marketplace listing, the command creates a ZPA access policy rule with v2 conditions for application access control. It differs from the plugin's `/check-access` command, which checks whether a user or group can access a specific URL via the policies of ZIA, Zscaler's internet access product.